Managing watchlists from a conversation with Claude is one use of the Webull plugin, which links a Webull account to Claude so that financial markets can be explored in natural language. For watchlists, the plugin's tool list in the Claude marketplace includes three names: one for creating a watchlist, one for deleting a watchlist and one for adding instruments. They are `create_watchlist`, `delete_watchlist` and `add_watchlist_instruments`.